**No more random numbers on the end of the link**

A food-truck finder asks Claude to read each vendor's "where we are now" page. Some answers named an earlier location, so the developer began tacking a random number onto every URL in the hope of forcing a new copy.

The web fetch tool on the Claude API caches results, and it has a switch for this. Setting `"use_cache": false` bypasses the cache and fetches fresh content. The parameter requires tool version `web_fetch_20260309` or later, which includes `web_fetch_20260318`:

```json
{
  "tools": [
    {
      "type": "web_fetch_20260309",
      "name": "web_fetch",
      "use_cache": false
    }
  ]
}
```

Skipping the cache increases latency, which is acceptable here because vendor locations change rapidly. Microsoft Foundry deployments hosted on Azure support only `web_fetch_20250910`, so cache bypass is unavailable there.